Stefan's consultancy was an early adopter: staff have searched mail and files through Claude for a long time. When they report that Claude can't send Teams messages, Stefan loosens the overall setting to No restriction, but nothing changes.

In a Team or Enterprise organization that used Claude's Microsoft 365 connector before write tools or the Teams write tools launched, some write tools (those that send, create, or update content) are blocked by default until at least December 9, 2026. Setting the connector's default restriction to No restriction doesn't turn on a tool that is blocked by default. Stefan has to open Organization settings > Connectors, find "Microsoft 365," and set each tool individually. A blocked tool turns on right away when set to Always allow or Needs approval. A tenant that consented before those launches also needs a Microsoft Entra Global Administrator to approve the updated permissions.